Without scraping and without inferring personal traits, a skill in the Reddit Ads Optimizer – Automations.app plugin for Claude connects three targeting inputs to hypotheses. Those inputs are Reddit communities, interests and keywords, as stated in the plugin's Claude marketplace listing. The skill responsible for this mapping is reddit-ads-community-targeting, part of the plugin's group of nine read-only skills for Reddit Ads.